After inheriting a neighborhood tool-lending app, a new maintainer finds the string `claude-haiku-5-5` in a config file. There are no comments, and she cannot tell whether the previous developer chose a current model or one that is on its way out. She considers swapping it just to be safe.

Claude Platform assigns each model a lifecycle status, and the status listed for Claude Haiku 5.5, the model behind that ID, is "Active (latest)". It was released on October 7, 2026, and its retirement is not sooner than October 7, 2027. Nothing about its status calls for a swap. The model is built for high-volume, latency-sensitive tasks such as classification, extraction and routing. To check again later, she can open the Model deprecations page, which gives lifecycle status and retirement commitments for every Claude model.